**The web search tool (Messages API)**

The web search tool is a tool in the Messages API that lets Claude search the web while it works on a request and then answer from what it finds. Without it, Claude answers from what it learned in training, so it has no knowledge of facts that are newer than that training or that were never part of it. Adding web search to a request hands the lookup work to Claude instead of leaving it to the developer. Not every cloud platform offers the tool.